**Q: I'm building agents with Claude Managed Agents and I keep hearing about agents that "learn" over time. Is there a talk that explains how that's supposed to work, and how I should think about designing memory?**

Yes. The Code with Claude session "Memory and dreaming for self-learning agents" is on that topic. Its description says it covers how two things, memory and dreaming, turn Claude Managed Agents into self-learning systems. It also walks through design considerations for memory architectures, which is the part that matches your design question. Dreaming, as the description presents it, is what verifies and enriches memory between sessions. The session's page on claude.com offers a recording to watch.